A warehouse planner named Tomás asks Claude to crunch a large batch of shipment records. The screen stays blank for a long stretch, and he cancels the request because he assumes it froze. The tool had been working the whole time.

His experience is the typical one when Claude calls a slow Model Context Protocol (MCP) tool, such as one that processes data or researches a topic. Users usually see nothing until the operation finishes, so a busy tool and a stalled tool look identical. MCP logging and progress notifications address this gap. The developer of the MCP server has the tool emit log messages and progress values between steps, using `context.info()` and `context.report_progress()` in the Python MCP SDK, and the client application shows them as they arrive.